Halima does onboarding calls for a bookkeeping app, guiding new users while she watches their browser live. Whenever a user reloads the page, her view drops and the tour stalls. She asks the engineering team whether this is a known problem.

It is a known one. The app uses the Zoom Cobrowse SDK, which lets a support agent view and assist a customer's browser in real time. The customer support co-browsing guide in the partner-built Zoom plugin, found in the GitHub repository anthropics/knowledge-work-plugins, lists "Session disconnects on page refresh" as a common issue. Its solution is to implement an auto-reconnection pattern, and it refers to a separate Auto-Reconnection reference for that work.

The engineers should tell this apart from the session limits the guide lists: tokens expire after 2 hours, and sessions end automatically after 10 minutes of inactivity.